**How do I find plugins that were never scanned? My attempt flagged all of them.**

*I added a null check to our Claude Enterprise Plugins API inventory job and now the entire list is in the review queue.*

Your check is probably correct. The optional, stricter test flags a plugin when `content_scan` is `null` or when `content_scan.assessment` is `null`. Either means no completed scan is reported for the plugin's served version.

Its known limit matches your symptom: where content scanning is off, this test can flag every plugin. Confirm whether scanning is on before relying on it. The basic tests don't include the null check. They flag `reach` of `remote`, an assessment of `warn`, `fail` or `unknown`, and a status of `errored`.